A university library's cataloging agent runs on self-hosted Claude Managed Agents with Docker Compose. The original administrator split the stack across more than one YAML file and gave it a custom name. A new administrator, working in a fresh terminal, has to stop and start that stack for a rollback.

The terminal needs two variables before any Compose command. `COMPOSE_FILE` must list every file when the stack uses extra Compose files. The list includes `docker-compose.yml` itself and any `docker-compose.override.yml`, so naming only the extras is incomplete. For a stack with an egress file:

```bash
export COMPOSE_FILE=docker-compose.yml:docker-compose.egress.yml
```

Because this stack has a custom project name, the administrator also exports that name as `COMPOSE_PROJECT_NAME`. The same setup applies later, when changing `CMA_SANDBOX_WORKSPACE_KEEP`, the limit after which idle sessions' `/workspace` files are deleted.